Lucas maintains an MCP client and wants servers to know that it can receive notices about upstream activity such as new messages. His first attempt simply fired subscription requests at every connected server to see which ones answered.

MCP Events (Beta, protocol revision `2026-07-28` or later) uses capability negotiation instead. The client declares support by including the extension's identifier in the per-request capabilities it sends:

```jsonc
{
  "params": {
    // Other fields...
    "_meta": {
      "io.modelcontextprotocol/clientCapabilities": {
        "extensions": {
          "io.modelcontextprotocol/events": {},
        },
      },
    },
  },
}
```

The value is an empty object. Lucas also has to drop his probing: a client must not send `events/*` requests to a server that hasn't advertised the extension. A server advertises it in its `server/discover` capabilities, so his client looks for `io.modelcontextprotocol/events` there before sending any such request.